A backend developer at a shipping company had planned to scan Claude's prose for phrases like "let me check the time" to guess which function to run. The approach is fragile, and she wants something structured that her Python code can read directly.

With tool use in Claude's Messages API, the ToolUse block in the response's `content` list supplies that structure. It includes four things:

- an ID for tracking the tool call
- the name of the function to call, such as `get_current_datetime`
- input parameters formatted according to the JSON schema she passed in the `tools` parameter
- the type designation `"tool_use"`

Her code can recognize the block by its `"tool_use"` type, choose the function from the name, and pass along the input parameters. The ID lets her keep track of which call she is handling, and no parsing of the text block is needed.